Whether a demand letter should carry "without prejudice" or "without prejudice save as to costs" turns partly on what the letter does. A settlement communication needs such a marking, whereas an assertion of claim often does not, and because jurisdiction affects the answer, the instruction is to ask when unsure. That guidance is how the demand-intake skill, in the litigation-legal plugin of Anthropic's claude-for-legal repository, treats marking.